**Worked Example: A Transcript Printer on the Zoom Video SDK for Linux**

Suppose a developer wants a C++ bot that prints each spoken line of a Zoom Video SDK session to the console. The steps below follow the `video-sdk/linux` skill of the partner-built Zoom plugin (anthropics/knowledge-work-plugins).

*Step 1: start transcription.* Starting and stopping belong to the session host, while participants get the messages by callback. Because host privilege is required, the bot asks the helper before it acts.

```cpp
IZoomVideoSDKLiveTranscriptionHelper* ltt = video_sdk_obj->getLiveTranscriptionHelper();
if (ltt->canStartLiveTranscription()) {
    ltt->startLiveTranscription();
}
```

*Step 2: choose a spoken language, if wanted.* This step is optional. The list of languages is checked for null and for emptiness before an entry is read, and the entry's language ID is what gets passed on. Here the first entry is used.

```cpp
IVideoSDKVector<ILiveTranscriptionLanguage*>* languages = ltt->getAvailableSpokenLanguages();
if (languages && languages->GetCount() > 0) {
    ltt->setSpokenLanguage(languages->GetItem(0)->getLTTLanguageID());
}
```

*Step 3: receive the text.* One callback delivers messages with a speaker name and content, and another signals when transcription starts or stops.

```cpp
virtual void onLiveTranscriptionMsgInfoReceived(ILiveTranscriptionMessageInfo* info) override {
    const char* speaker = info->getSpeakerName();
    const char* content = info->getMessageContent();
    printf("[%s]: %s\n", speaker, content);
}

virtual void onLiveTranscriptionStatus(ZoomVideoSDKLiveTranscriptionStatus status) override {
    // ZoomVideoSDKLiveTranscription_Status_Start or _Stop
}
```

*Step 4: keep the callbacks light.* Both functions run on the SDK's internal threads. If the bot later does heavy work on each line, that work should leave the callback and go through a message queue for asynchronous processing. If the bot is meant to shut down when the status turns to `_Stop`, it must not call `cleanup()` from within `onLiveTranscriptionStatus`, since `cleanup()` is not to be called inside any callback.